**Mood in the oncall-kit weather routine**

A mood is the one-word health summary computed by the weather routine in the fictional weather-week example of anthropics/oncall-kit, a GitHub repository from Anthropic. Values seen in the log include `sunny`, `partly_cloudy` and `overcast`, and the tiers come from the tier table in `ONCALL.md`. Computing a mood does not by itself produce a message. When a full cycle ends with no gate fired (a gate being a condition that triggers a post), the routine skips:

```
Tue 13:10  full cycle · sunny · no gate fired · skip ("channel picture current")
```